**Q: A colleague told me that even with Claude Code's sandbox on and deny rules set, a shell command might still be able to read my SSH keys. That sounds plausible to me, but is it true?**

Your colleague has it right. Anthropic's AI-native SDLC playbook notes that `permissions.deny` governs Claude's file tools, while a sandboxed shell command could still read ~/.ssh or ~/.aws/credentials by default. The fix in the playbook's managed settings example is a `credentials` block inside `sandbox`:

```json
{
  "sandbox": {
    "credentials": {
      "files": [
        { "path": "~/.ssh", "mode": "deny" },
        { "path": "~/.aws/credentials", "mode": "deny" }
      ],
      "envVars": [ { "name": "GITHUB_TOKEN", "mode": "deny" } ]
    }
  }
}
```

That block denies reads of the listed paths and strips the named secrets, here GITHUB_TOKEN, from the environment of every sandboxed command.